**Q: What does product-legal's cold-start interview treat as the most important thing to learn about my company?**

What the company does. Part 1 of the `cold-start-interview` skill, titled "The company" and budgeted at 3-4 minutes, opens with that question. The skill, which belongs to the product-legal plugin in Anthropic's anthropics/claude-for-legal repository, calls the answer "the single most important context." Its stated reason is that a SaaS vendor's playbook, a hardware distributor's playbook and a services firm's playbook are completely different.